**Quick placement question. For automatic prompt caching with the Claude API in TypeScript, does `cache_control` belong inside my message objects or somewhere else?**

For automatic caching it sits at the top level of the request. In `client.messages.create`, `cache_control: { type: "ephemeral" }` is a sibling of `model`, `max_tokens`, `system` and `messages`, and the message objects stay as they are. Prompt caching lets later requests reuse repeated context at a lower price, and with the field in this position the API caches the last cacheable block for you.

```typescript
const response = await client.messages.create({
  model: "claude-opus-5-6",
  max_tokens: 16000,
  cache_control: { type: "ephemeral" },
  system: styleGuideText,
  messages: [{ role: "user", content: "Check this paragraph against the guide" }],
});
```